**In a full model audit, what does audit-xls treat as the first priority, and why?**

Whether the balance sheet balances comes first. The audit-xls skill in Anthropic's anthropics/financial-services repository states the rule as "BS balance first", reasoning that if the balance sheet doesn't balance, everything downstream is suspect. Its test is that Total Assets = Total Liabilities + Equity in every period. When that test fails, the skill directs Claude to quantify the gap for each period and trace where it breaks, and an unbalanced balance sheet is graded Critical in the findings table.